"A few hours of a lawyer's time at the right moment is usually cheaper than the mistake." That argument closes the explanation that non-lawyers receive about attorney-review safeguards when they set up the regulatory-legal plugin. The explanation rejects the label of disclaimer and draws a line instead: research, organization and structure are what the plugin does well, while licensed legal judgment on a particular situation is beyond a tool. The wording is in the cold-start-interview skill of the anthropics/claude-for-legal repository.